A newly hired security lead turns on Claude Code telemetry, watches events arrive in the collector, and waits for Claude Code to warn him about odd behaviour, such as one account suddenly running far more commands than usual. No warning comes.

That is by design. Claude Code emits only the raw OpenTelemetry event stream. Anomaly detection, baselining of normal activity, correlation across sessions, and alerting all have to be set up in the organization's SIEM (Security Information and Event Management platform) or observability backend.

He routes the events there and writes the rules himself, using events such as `tool_decision`, `tool_result`, and `auth` as inputs and `session.id` to group activity by session.